**Fresh tokens still running in the previous workspace**

*I changed our Linked billing app's default workspace, refreshed everyone's tokens seconds later, and the new tokens still run in the old workspace. Bug?*

It's a matter of timing. The default workspace of a Linked billing (beta) app is where requests with customers' own access tokens run. After you save a different one in the Claude Console, the change takes a few minutes to reach `auth.claude.com`. A refresh during that wait can return tokens that still run in the earlier workspace.

Let those minutes pass, then refresh the OAuth tokens of every customer who has a refresh token. Leave the earlier workspace unarchived until the whole move is finished, because archiving it revokes its customers' OAuth tokens.